Live text commentary for amateur football matches has to appear within moments, so the developer of a sports app wants Claude to reason less before replying. The Claude API has two distinct settings for this:

```
thinking: {type: "disabled"}
thinking: {type: "between_tools"}
```

The first turns thinking off. The second turns off up-front thinking. Models differ in which they accept, and the Models API reports each one separately inside `capabilities`, under `thinking.types.disabled` and `thinking.types.between_tools`.

When `supported` is `false`, sending that setting gets a 400 error. Claude Sonnet 5.5, for instance, reports `false` for `disabled` and `true` for `between_tools`, so the app would use the second setting there. A `true` still leaves room for rejection: the request may carry an effort level that the model doesn't allow with that setting, so the developer should test the setting and the effort level together.